Because the 6-8K words of company research written in Task 1 are considered professional, substantive analysis already, Anthropic's initiating-coverage skill (financial-services repository) does not want them rewritten for the final equity research report. Claude is told to keep the text almost verbatim and limit itself to reformatting the markdown for Word, placing Task 4 charts throughout, and small style changes for consistent formatting. That rule is Step 5 of the skill's Task 5, Report Assembly.